**Must every paginated request repeat exactly the same query parameters?**

*With other APIs I've learned to freeze the whole query once I hold a cursor. Is Claude Managed Agents equally strict?*

No, only the sort direction is fixed. When you page through a Claude Managed Agents (beta) list endpoint by passing a cursor in the `page` query parameter, filters and `limit` (the maximum items per page) can change between requests. You could fetch a first page with `limit=10` and the next with `limit=50`, using the `next_page` cursor from the first response. The exception is `order`, the `asc` or `desc` parameter on endpoints that support sorting. A cursor encodes the `order` it was created under, so sending it with a different `order` returns a 400.